# OpenTelemetry destinations in the Claude API

An organization on the Claude API can export OpenTelemetry spans to a collector that it runs. The object that describes where those spans go is a telemetry destination. It bundles four things: an OTLP/HTTP endpoint, the request headers that accompany every delivery to that endpoint, a setting for what the exported spans contain, and the set of workspaces it covers.

Destinations are owned by the organization. Routing follows coverage: when a workspace produces spans, every enabled destination that covers the workspace receives them, so two destinations with overlapping coverage both get those spans.

A destination is registered with `POST /v1/organizations/telemetry_destinations`, one of the beta organization endpoints. The response is a `BetaTelemetryDestination` object whose `type` is `"telemetry_destination"` and whose `id` has the form `tdst_...`. The new destination begins in state `enabled`, with no separate step to switch it on. Each organization may hold up to 10 destinations, and disabled ones are counted in that total.

Coverage is chosen with the `workspaces` parameter, which has three forms. With `type: "all"` the destination covers every workspace of the organization. A second form covers only the workspaces on a list, and a third covers everything except the workspaces on a list. The `all` form takes no `workspace_ids`, and an update that switches a destination to `all` empties its workspace list.

The returned object also carries `delivery_health`. Its `traces` field holds the most recent results of span deliveries to that destination, which makes it the place to check whether a collector is receiving data.